A backend developer at a game studio wants to know how a task created in the cloud ends up running on the machine under her desk. In the OpenShell demo for Claude Managed Agents (in the `anthropics/claude-quickstarts` repository), the machine pulls the work. A self-hosted environment is a work queue that the user's own machines claim sessions from. The host runs `ant beta:worker poll`, a command of the `ant` CLI, against that environment. For each session the poller claims, its `--on-work` script runs the worker, `ant beta:worker run`, inside that session's NVIDIA OpenShell sandbox. The two commands sit in different places: the poller runs on her host and claims sessions, and the worker runs within the sandbox, where file and network access is limited by `policy.yaml`.